A logistics company lets its staff ask Claude about shipments through an internal tool server, reached over an MCP tunnel in Claude Enterprise. During installation, the engineer pasted in a mistyped address. The first run accepted it without complaint, and she now plans to change the line in her configuration and redeploy.

The typo got through because the tunnel's setup component can't check the domain. Setup also stores the tunnel domain and the tunnel ID at its first run, so the wrong value has been saved.

A stored domain or ID is corrected through a procedure whose steps must be followed in order. She first edits the wrong value without deploying it. Next, she gets credentials for the correct tunnel if they are needed. After that she deploys the correct value, and finally she tests the tunnel with a tool call.